**A colleague told me to click the trash icon to uninstall a plugin in the Claude Code VS Code extension, but my plugin rows offer a three-dots menu. What changed?**

The uninstall control depends on the **New Look** setting, so you and your colleague likely have it set differently. Open the plugins dialog by typing `/plugins` in the prompt box and find the plugin's row. With **New Look** on, select **More actions > Uninstall** on that row; **More actions** is the three-dots button. With **New Look** off, click the trash icon on the row. Either way, the plugin is uninstalled from the scope displayed on its row.